**Q: We're leaning toward a community-built MCP because someone else already did the work. What's the downside we should plan for?**

You own it the moment it breaks, without having written it. That is the repercussion the Claude for Manufacturing plugin's access ladder attaches to Tier 2, the community or third-party MCP rung. The ladder offers two ways to handle it: fork the server into the customer's control, or budget for the day the vendor changes its API and the maintainer has moved on. Timing is part of the guidance too. The customer is to hear this before the server is wired in, not after.